`messages.batches.create()` in the `anthropic` Python SDK 1.x takes a `params` dict for each request, described by a TypedDict. That TypedDict no longer lists the sampling keys `temperature`, `top_p` and `top_k`, so a type checker flags them. At runtime, though, the SDK still forwards the key to the API. A batch request that has to keep one of these settings can leave it in its own `params` dict, provided the code sends API version `2023-06-01` and the pinned model accepts the parameter.